Running a worker for a self-hosted sandbox on Claude Platform on AWS involves giving its principal AWS IAM permission to handle the work items of an environment. No other kind of principal should receive that permission; it belongs only with those that run self-hosted environment workers. The action is named `ProcessEnvironmentWork`, in the `aws-external-anthropic` namespace, and one way to obtain it is the managed policy `AnthropicSelfHostedEnvironmentAccess`, which includes it.